The `claude_agent_sdk/hosting` directory of the `anthropics/claude-cookbooks` GitHub repository holds the deployable code that goes with Anthropic's Hosting cookbook, a notebook walkthrough of hosting a Claude Agent SDK agent. Three deployment targets are covered by that code: Docker, Modal, and Kubernetes. The notebook itself sits one level up, at `claude_agent_sdk/07_Hosting_the_agent.ipynb`.